Friday's deploy of a crossword-clue assistant switched the thinking configuration partway through long editing sessions. Replies look fine and no errors appear, so the developer is ready to close the ticket.

One check remains. A change to the thinking configuration invalidates Claude's prompt cache, as do changes to `effort`, `speed`, the system prompt or a tool definition. After any such change on the Claude API, confirm that cache reads have not dropped. A drop means part of the prefix is being written again, at 1.25x the input price for the 5-minute cache, instead of read at a small fraction of the input price.

If reads have fallen, cache diagnostics shows where the prefix diverged. That location is what to fix, since the cache matches byte for byte through tools, system prompt and messages, and everything after the divergence is invalidated.